**"A network rule of the organization" in a Claude Tag credential error**

Even a partial block, covering just some methods or paths, is enough to stop a credential request in the beta Claude Tag API, available to Claude Enterprise organizations only. The `400` response reads:

```text
{allowed_hosts or auth.token_endpoint}: a network rule of the organization blocks requests to a host, or holds them for approval
```

The network rule is a Bundle's domain entry. It needn't be in the credential's own Bundle: any Bundle qualifies, wherever it's attached. On a credential request, this is `credential_host_restricted`.